When the fingerprint command prints nothing for an install of a Claude Enterprise MCP tunnel, that install may still be serving a certificate authority (CA), and so may a tunnel that went back to its old CA. Record any such CA before you remove an install. Likewise, an install in the middle of changing CAs needs the old fingerprint from your records alongside any new one printed. These are the special cases of the step that finds which installs share the CA.